# Support Reply: "Claude Mentioned an Identifier That We Never Sent"

**Ticket.** Our chat product uses async tools on the Claude API: slow custom tools get a running result first and a late result when they finish. One of Claude's replies included a short code for a pending call. It matches no `tool_use` `id` in our logs. Is something leaking, and should we track it?

**Reply.** What you describe fits the short reference that the API assigns to each async call. The API inserts a little text of its own into running results and late results, and the reference is part of that text.

There is nothing to track. The reference exists for Claude alone, and it is separate from the call's `id`. Your code doesn't send it or parse it, and the same goes for all other text that the API adds to results or to the system prompt. Keep matching results to calls with `tool_use_id`.

Treat the reference as visible. It can show up in Claude's responses or in its thinking, so whoever can read those, your users included, can read the reference too. It is no proof that a result is real, so don't build a check on it.

The added text also affects your token figures:

- Text added to running results and late results counts toward input tokens.
- For a late result, that includes one or two tokens per line of your output.
- When the wait tool is in `tools`, the API might add a short paragraph to the system prompt. This paragraph isn't counted as input tokens, although it occupies part of the context window.